**We stripped almost everything out of our Claude Code managed settings, just one leftover key. A developer signed in and says the org's settings won't apply. Surely one key isn't the cause?**

One key is enough. If a single managed setting stays behind, the computer still ignores the Enterprise Admin Console. The developer sees `Signed in to the organization` together with:

```text
The organization's settings won't apply on this computer, because the computer's own managed settings take priority.
```

Their own Claude login or API key can also stop working, until you finish the removal or they run:

```bash
claude auth logout
```

Remove all of it: `managed-settings.json` and drop-in files, the MDM profile, or the registry policy for Claude Code. Keeping some settings beside the console is a separate setup.